**How to bring an `examples/` folder up to `anthropic` Python SDK 1.x**

Sample folders mix scripts, notebooks, requirements files and copied third-party code. When such a folder is in scope for a 0.x to 1.x upgrade, work through it in this order.

**Draw the boundary.** Exclude virtualenvs, `.git`, build output and vendored code from every search. If a sample bundles someone else's library, leave it as it is, and do the same for installed packages.

**Find the pins.** Use `rg -n -F`, which matches literal strings and prints line numbers. In this folder the exclusions are `.venv`, `vendor` and `build`:

```bash
rg -n -F -e anthropic -e httpx-aiohttp -e httpx_aiohttp \
  -g '!.venv' -g '!vendor' -g '!build' examples/
```

The `anthropic` entries in manifests and lockfiles are pins to change. `httpx-aiohttp` is the other pin to look for, and it can be spelled with a hyphen or an underscore.

**Open the notebooks as text.** An `.ipynb` file stores its cells as JSON strings, so the same searches match inside them. Edit those strings directly, including any `%pip install` line, and confirm that the file still parses as JSON.

**Check for `bytes`.** Samples that show custom requests may pass `b"..."`, an `.encode()` result or a bytes variable as `body=` to `client.get`, `post`, `put`, `patch` or `delete`. List each one for review. Then read through `default_headers`, `extra_headers` and `ANTHROPIC_CUSTOM_HEADERS`, looking for `bytes` values and for the same header repeated in different casings.